**Using a different directory for Anthropic profiles in Claude Code**

Your Anthropic profiles live in the Anthropic configuration directory. To point Claude Code at another path for that directory, set the environment variable `ANTHROPIC_CONFIG_DIR`. In a settings file's `env` block, write the absolute path, because no shell processes those values and shorthand such as `~` or `$HOME` stays as typed. The directory shown is only an example.

```json
{
  "env": {
    "ANTHROPIC_CONFIG_DIR": "/home/you/other-config"
  }
}
```